`claude plugin validate` was changed in Claude Code 2.1.346 to report files in a plugin's `bin/` folder as a note, not a warning. As a result, `--strict` no longer fails on them. The release also gave `claude plugin uninstall` and `/plugin` a new warning, shown when a plugin's saved options or secrets may not have been deleted. That warning says what to do next.